**Worked Example: Drafting a Page in Mintlify and Paying for the Claude Usage**

Suppose a documentation lead at a software company needs a new page for a feature, and the company keeps its docs on Mintlify, a documentation platform whose assistant and agent are powered by Claude.

**Step 1: Describe the page.** The lead tells Mintlify's agent what is needed. In docs drafting, a description works for a new page or for edits to an existing one.

**Step 2: The agent writes.** It produces the page in the team's style. According to Mintlify's Claude Marketplace listing, every update, like every assistant answer, stays grounded in the company's own docs and API specs. The listing says Claude's role is to give readers clear answers and keep docs current as the product changes.

**Step 3: Review.** The agent opens a pull request, a proposed change that the team can review.

**Step 4: Consider linked billing.** Anthropic bills this company's Claude Platform organization directly, which is the condition for Mintlify's linked billing, a beta feature. The company links its organization in Mintlify, and Anthropic then bills it for the Claude usage there.

**Step 5: Choose how to pay.** If the company has an existing Anthropic commitment, it can use that; it can also pay as you go. Before counting on any credits, the lead notes that some can't be used. Any Mintlify subscription the company has is billed separately from the Claude usage.